`message.Accumulate` and `runner.LastMessage()` both lead to a finished message in the Claude API Go SDK, and each belongs to a different streaming style. `Accumulate` is for a plain stream from `client.Messages.NewStreaming`, where the application calls it manually with every event. `LastMessage()` is for the beta streaming tool runner from `client.Beta.Messages.NewToolRunnerStreaming`, which builds messages on its own and exposes the last one.

```go
// plain stream, inside the stream.Next() loop
if err := message.Accumulate(stream.Current()); err != nil { log.Fatal(err) }

// beta tool runner, after the runner.AllStreaming(ctx) loops
message := runner.LastMessage()
```